Doppel's guardrails limit what its self-healing phishing detection loop can do. The loop may change detection logic but not the evals it is graded against, and the model proposing a change never approves it. A change that only fits the examples it was shown appears as a regression on the sealed holdout, a test set the system doesn't see. Anthropic's case study says Doppel also built a system that identifies noisy evaluation cases, gives them extra scrutiny and caches judgments at the case level, providing the statistical significance of multiple evaluation runs at a fraction of the cost.